Before her team adopts a new blockchain data integration, an analytics lead wants to see which named operations handle looking things up and which handle running queries and fetching output. She plans to put the names in the team's internal guide.

The tool list of the Allium connector for Claude gives her both groups. For documentation and schemas, meaning the descriptions of Allium's tables, it includes:

```
browse_docs
search_docs
search_schemas
```

For SQL, the database query language, and for results, it includes:

```
run_sql_query
get_query_run_results
get_terminal_results
```

The two sets line up with what Allium's marketplace listing says the connector does: find the right table in Allium's schemas and docs, and run SQL across 135+ chains. Her guide can carry all six names under those two headings.